**IP addresses for Claude for Government hosts**

Claude for Government does not publish IP addresses for its service host or its sign-in host. The service host handles configuration and model inference for Claude Desktop, and the sign-in host is reached from the user's browser. The Claude API documentation has an IP addresses page, but that page covers the Claude API and does not describe the Claude for Government hosts.